**Auditing code that touches the message list**

When reasoning disappears from Claude API conversations on Sonnet 5.5 or Claude Fable 5.1, inspect every place the application handles past messages. Does it convert them into its own types and back, losing detail? Does a size cap remove media? Are reminders added for one turn and removed on the next? Does it shorten old tool results, truncate the transcript, or compact it on the client? All six practices change what precedes a `thinking` block, and so they break preserved thinking on models that have this check.